**Deciding whether a workflow's agents move forward with your edits**

For each agent that a workflow or a delegating agent can use, you choose between a fixed version and a moving one. In the Anthropic Terraform provider, that choice lives in the entries of `predefined_agents`, under `workflows.enabled` or `subagents.enabled`.

```hcl
workflows = { enabled = { predefined_agents = [
  { agent = { id = anthropic_beta_agent.researcher.id, version = 1 } },
  { agent = { id = anthropic_beta_agent.reporter.id, version = anthropic_beta_agent.reporter.version } }
] } }
```

Here the researcher remains at version 1 because its value is a literal. The reporter's entry is a reference, so any apply that changes the reporter refreshes the list.